**Q: I've tuned enough systems to be suspicious. Weren't Anthropic's automated tuning results on tau2-bench retail just scored on the same tasks the search optimized against?**

They weren't. For the two searches driven by the Claude API skill's `hillclimb` command, an automated configuration search, Anthropic split the retail domain's 114 tasks in half: 57 search tasks and 57 held-out tasks. The held-out numbers come from tasks the search never read. Scoring depth varied by role. Starting points and the confirmed configuration are the mean of three held-out runs, kept steps were judged on two runs, and other candidates got one or two runs. The first search started from Claude Opus 5 and the second from Claude Sonnet 5, both with prompt caching on.